Wen maintains both the Android and the iOS version of a clinic's appointment app, and he is writing down what must happen when a patient finishes talking to support. He wants the exit path checked as carefully as the entry path. The Contact Center Android runbook in the Zoom plugin, part of Anthropic's knowledge-work-plugins repository, covers this in its step on cleanup and upgrade posture for Zoom Contact Center integrations.

For cleanup, the runbook says to end the channel session and to release service resources cleanly. Wen puts both actions on his list. Although the runbook is written for Android, it carries one note that concerns his other codebase: iOS integrations should forward app lifecycle callbacks. He adds that item to the iOS list.